# How to prepare for attaching a customer-managed key with Access Transparency

Access Transparency is the Anthropic feature that records each human view of an organization's covered content by Anthropic personnel and delivers those records through the Compliance API. It interacts with customer-managed encryption keys (CMEK), so the order of setup steps matters.

**Step 1: Turn on the Compliance API.** Do this before you attach the key.

**Step 2: Confirm approval.** Check that Anthropic has approved your organization for Access Transparency. If either the Compliance API or the approval is missing, Anthropic can refuse to attach the key. Organizations with Enterprise Frontier Safeguards or Enterprise Data Controls already have the approval, because both offerings include it. Everyone else requests it from their Anthropic account representative. Being approved is a precondition only: it does not switch Access Transparency on.

**Step 3: Attach the key.** This action can turn Access Transparency on. Its reach depends on the first case that matches you:

1. If your organization offers Enterprise Frontier Safeguards to customers and carries their traffic, it is not enabled organization-wide. It comes on one workspace at a time.
2. On Claude Platform, Claude Platform on AWS, or Claude Models on Google Cloud (Anthropic managed), only the workspace receiving the key gets it.
3. On Claude Enterprise, the whole organization gets it, although content in claude.ai is not covered.

**Step 4: Prepare a key for reading.** Events are read from the Compliance API Activity Feed with either a Compliance Access Key or an Admin API key. If you choose an Admin API key, create it after step 1, since one that predates turning on the Compliance API cannot read the feed.